Two donation bins have been counted at a food bank, and `claude-opus-5-6` asks the Go backend's `add` tool for the total. The developer reaches into `block.Input` expecting numbers and finds bytes.

In the Claude API's Go SDK, `block.Input` is only a `json.RawMessage`, not a parsed value, so a manual tool loop decodes the arguments itself. Declare a struct whose `json` tags match the property names in the tool's input schema, here `a` and `b`, both integers. Take the raw JSON string from `variant.JSON.Input.Raw()` and pass it to `json.Unmarshal` from `encoding/json`:

```go
switch variant := block.AsAny().(type) {
case anthropic.ToolUseBlock:
    var in struct {
        A int `json:"a"`
        B int `json:"b"`
    }
    if err := json.Unmarshal([]byte(variant.JSON.Input.Raw()), &in); err != nil {
        log.Fatal(err)
    }
    result := fmt.Sprintf("%d", in.A+in.B)
    toolResults = append(toolResults, anthropic.NewToolResultBlock(block.ID, result, false))
}
```

Run this only when the stop reason is `anthropic.StopReasonToolUse`.